**Q: I've run integrations that dragged on for months of prompt tuning. How much work did it take BrainLogic to get Claude into Zapia?**

Very little, by the account of Juan Olloniego, Head of Engineering at BrainLogic, the startup behind the Latin American AI assistant Zapia. In Anthropic's case study he said: "Integrating Claude into our platform was quick, required minimal prompt engineering and had high-quality outputs." Prompt engineering is the work of writing and refining the instructions given to a model. Olloniego put the timeline at "a couple of days plus testing" and concluded, "So it worked out of the box."